**Retrying an MCP server connection by hand in the Agent SDK**

Sometimes a Claude Agent SDK application wants to trigger another connection attempt itself, for instance when a remote MCP server that supplies its external tools shows `"failed"`. Claude Code does retry HTTP and SSE servers in the background after transient errors, but a manual retry is also available in both SDK languages. Python code calls `ClaudeSDKClient.reconnect_mcp_server()`, and TypeScript code calls `reconnectMcpServer()`. The resulting status can be read with `ClaudeSDKClient.get_mcp_status()` or `mcpServerStatus()`, respectively.